Whether a conversation with unfinished tool calls stays eligible for zero data retention (ZDR) on the Claude Messages API depends on whether it uses a message thread. On a thread, which isn't ZDR eligible, the thread's retention governs the whole conversation, and calls still marked `status: "running"` get no separate treatment. Off a thread, those open calls bring no added storage, and ZDR eligibility holds, with restrictions for Covered Models. The feature that produces such open calls is async tools.